**Installing a plugin normally turns it on**

In Claude Code, a plugin becomes enabled as part of being installed, so there is usually no separate activation step left in which to reconsider it. One exception exists, and it needs two conditions to hold together: the plugin's manifest or its marketplace entry sets `defaultEnabled: false`, and you haven't enabled the plugin on your own. In that case the plugin is installed but stays off.